Four identifying fields sit near the top of each matter file in the claude-for-legal regulatory-legal plugin: `**Slug:**`, `**Opened:**` with a date in YYYY-MM-DD form, `**Status:**` set to active, and `**Confidentiality:**` with a choice of standard, heightened or clean-team. Above them is a work-product header whose content depends on the role of the person using the plugin:

```markdown
[WORK-PRODUCT HEADER — per plugin config ## Outputs — differs by role; see `## Who's using this` in the practice-level CLAUDE.md]
```

This opening block comes from the `matter.md` template in the matter-workspace skill.